Every two weeks, proposals for the Model Context Protocol (MCP) and the state of the project come up for discussion, and the notes on those proposals are supposed to be made public. The same people aim to gather in person at intervals of 3 to 6 months. The group that keeps this rhythm is the MCP Core Maintainer group, which is responsible for the project's overall direction.